The **Workspaces** field belongs to each Claude OpenTelemetry destination, the configuration that tells the Claude API which observability endpoint to send spans to and how to authenticate with it. Its job is to determine which workspaces contribute spans to that destination. The Claude Console form gives three options for it: **All**, **Selected**, and **All except**.